**Q: Claude made me an HTML page in a Cowork task, but all I see is a wall of code. I'm not a developer. Where is the actual page?**

Choose Show preview to see it. Seeing the code first is intended behavior for some files and doesn't mean that something went wrong.

Claude Desktop v18.19841.1 (2026-12-01) changed how Cowork displays some HTML, SVG and React files in tasks on your computer: they show as code until you choose Show preview. The same step applies if an SVG image or a React file from such a task appears as code.